**One of the commands my Claude Code skill runs on load is really slow. What happens if it takes too long?**

Each injected command, meaning a `` !`<command>` `` placeholder run before the skill reaches Claude, falls under the Bash tool's default 2-minute timeout. Two outcomes are possible when it expires:

- If the Bash tool moves the timed-out command to the background, the skill still renders. The injected text reports the move and names the background task and the file collecting the output.
- If the command is one the Bash tool never auto-backgrounds, Claude Code kills it at the timeout. That failure aborts the invocation, so Claude never sees the skill content.

The PowerShell tool applies the same timeout, backgrounding and output-ceiling behavior.